Request rules in Resumable Messages specify which fields can change from one request of a turn to the next. The feature is a Claude API beta (header `resumption-2026-10-08`) in which a response may pause at `max_tokens` or the server timeout and be continued by a resuming request. Before altering a field in that follow-up request, a developer should confirm that the rules permit it. One related constraint concerns `messages`: items from `incomplete_content` are informational and must not be sent back there.